An insurance-quoting platform alerts its security manager each time a risk is accepted in its Claude organization. One morning an alert arrives, yet everyone says they accepted nothing. The rule was:

```sql
type == "org_security_control_attestation_updated"
AND status == "accepted_risk"
```

In the Compliance API Activity Feed, an automatic Security posture change keeps the attestation's `status`. An attestation that ended on its own, with the action `lapsed`, can still read `accepted_risk`, although no person accepted anything at that moment. One more condition in the security information and event management (SIEM) rule removes these matches:

```sql
AND actor.type != "system_actor"
```

A rule matching `status == "control_failed"`, for controls attested as Failed, needs the same exclusion, since an automatic change there is not a person's attestation either.